**Q: I paused the claude-quickstarts Autonomous Coding Agent Demo partway through. I think I can already try the app it's building without waiting for it to finish. Can I?**

You can. The README of Anthropic's demo says that the generated application can be run after the agent completes or pauses. Change into the project's folder, which is `generations/my_project` in the README's example, and run the setup script that the agent created:

```bash
cd generations/my_project
./init.sh
```

The manual alternative, typical for Node.js apps, is:

```bash
npm install
npm run dev
```

The application will typically be available at `http://localhost:3000` or similar. For the exact URL, check the agent's output or `init.sh`.